# Worked Example: An Equal-Groups Item under k12-check-for-understanding

This illustration applies the math rules of the `k12-check-for-understanding` skill, from Anthropic's anthropics/k12-teacher-skills repository, to a hypothetical grade 3 standard whose verb is *represent*.

**Classify the rigor.** The skill has Claude read rigor from the standard's verbs. *Represent* sits with *understand* and *explain*, so the check is conceptual. *Fluently*, *compute* or *solve* would have made it procedural, *use … to solve real-world problems* would have made it application, and a standard spanning two would be Mixed.

**Choose a representation.** A conceptual K–8 check needs at least one item that includes or describes a diagram, number line, area model or tape diagram, since a purely symbolic item would measure procedure. If the confirmed component names a form, that form is used. Here it is a diagram of dots.

**Describe the figure.** The figure says in words what it shows: "4 groups of 3 dots each", not "dice".

**Repair the stem.** "Which expression matches the picture?" fails, because factor order is a convention and the picture cannot decide between 4 × 3 and 3 × 4. "Which expression shows the number of groups times the size of each group?" is settled by figure and stem together.

**Check the sentences.** Grades 3–5 get about 12 words and at most one subordinate clause, compared with about 8 words for K–2 and about 15 for grades 6–8. Each sentence holds one idea, actor first, in the present tense and without idioms. Longer ones are split.

**Reveal the thinking.** Each wrong choice maps to a named error. A constructed-response version asks "How do you know?" at grade 3, where grade 6 would see "Explain how you decided". At least one item in the check must also let a faulty method reach the correct answer or expose partial understanding.